**Q: I've been reading the S&P Global tear-sheet skill and it seems strict about using its own docx-js helper functions. What are they actually guarding against?**

They target five Word formatting faults. In the tear-sheet skill from the S&P Global plugin (anthropics/financial-services), black-background tables are prevented by enforcing `ShadingType.CLEAR` everywhere. Separate horizontal-rule paragraphs under section headers are replaced by a `border.bottom` on the header paragraph itself. The key-value table in the company header loses its lines through `borders: none`. Bullets stay consistent because only the `•` character is used, and missing footers are avoided because the exact footer structure is provided. The shading and border settings look like this:

```javascript
shading: { type: ShadingType.CLEAR, color: "auto", fill: headerFill },

border: {
  bottom: { style: BorderStyle.SINGLE, size: 1, color: COLORS.TABLE_BORDER },
},
```